Stopping the container does not erase a conversation with the claude-cookbooks research agent when Anthropic's Tier 1 Local Docker setup runs in hybrid mode, its server path. A developer can check this by stopping the container, running `docker compose up` a second time and sending one more follow-up, which the agent answers with its earlier context intact. The context survives because the container's `/data` directory was persisted on the host in `./sessions`.